# Lab notebook: responses with no `fallback` block

*Setup: Claude API, server-side fallback beta `server-side-fallback-2026-07-01`. The feature retries a refused request on another model. I collected responses that had no `fallback` block and looked for a cause for each.*

**Run A: answered by the fallback model.** This one is not a fault. The turn has a `fallback_message` entry, and sticky routing had sent it directly to the fallback model. No model declined, which is why the block is absent.

**Run B: refused, `fallbacks` set to `"default"`.** A possible cause is that this refusal category has no recommended model within my access. Next step: if the requested model has permitted fallback models, name them in a list.

**Run C: refused, sent on a message thread.** Threads can cause the API to skip a fallback model. Next step: drop the thread and send the conversation in full, so that the skipped model becomes reachable.

**Run D: refused in mid-stream during a tool call.** The tool-use block was open when the refusal came, and the API doesn't retry in that state. Next step: retry from my own code and redeem the fallback credit.

**Run E: refused, request carried a schema.** Structured outputs and strict tool use have cases that get no fallback. Next step: check whether this request is one of them.

**Run F: refused, excluded category.** Server-side fallback never retries these categories, so editing the `fallbacks` value changes nothing here.